Raj is writing two skills for Claude Code. One deploys his app, and he wants it to run only when he asks. The other holds his code style notes, which Claude should draw on without it being something he calls himself.

According to the claude-automation-recommender skill in the claude-code-setup plugin, frontmatter (the YAML block at the top of a skill's `SKILL.md`) controls who can invoke a skill. Setting `disable-model-invocation: true` makes it user-only, meant for side effects such as deploy, commit or send. Setting `user-invocable: false` makes it Claude-only, meant for background knowledge. Omitting both is the default, and then both the user and Claude can invoke it.

His deploy skill follows this shape:

```yaml
---
name: [skill-name]
description: [what it does]
disable-model-invocation: true  # for user-only
---
```

His style notes would use `user-invocable: false` instead.